**Just generated a `build.gradle.kts` project. What coordinates pull in the Claude SDK for Java?**

The group is `com.anthropic` and the artifact is `anthropic-java`, so the full name of the Anthropic Java SDK is `com.anthropic:anthropic-java`. Because a `.kts` build file uses Gradle's Kotlin DSL, the dependency for version 3.27.0 is written as:

```kotlin
implementation("com.anthropic:anthropic-java:3.27.0")
```

That one artifact supplies `AnthropicOkHttpClient`, the class you use to create a client for the Claude API. It runs on Java 8 or later. Cloud platform integrations and the client-side MCP helpers aren't inside it; those come as separate add-on artifacts that you declare next to it at the same version.